The dsar-response skill of Anthropic's claude-for-legal privacy-legal plugin addresses extensions and fees in its acknowledgment letter template for Data Subject Access Requests (DSARs). The requester is told that if more time is needed, because the request is complex or other requests from them arrive at the same time, they will hear before the initial deadline and be told why; the controlling provision is cited if the regime allows an extension. The letter says no fee applies, or that a fee applies only if the regime permits it and the request is manifestly unfounded or excessive, with the provision cited.